**First step when the extension misbehaves**

Priya builds mobile apps on a Mac, and one morning the Claude Code extension in VS Code stops behaving as it did the day before. She is about to dig through settings one by one.

The Claude Code VS Code extension has a standard first step that comes before any specific fix. She should update the extension and then reload the editor window:

1. Open VS Code's Extensions view and update the Claude Code extension.
2. Open the Command Palette with `Cmd+Shift+P` on Mac. On Windows or Linux, the shortcut is `Ctrl+Shift+P`.
3. Run **Developer: Reload Window**.

The order is update first, reload second. If the problem remains afterward, Priya can move on to the fix for the particular error message or symptom she sees.